**Q: Surely searches get cheaper if I move our nightly company-lookup job to Claude's Message Batches API? Any catch?**

The searches don't get cheaper. You can include the web search tool in Message Batches API requests, but web search calls made through a batch are priced the same as those in regular Messages API requests. On the Claude API, that is $10 USD per 1,000 searches, plus token costs for search-generated content.

The catch is time. To protect shared capacity, the Batches API throttles web search requests for each organization, so a large batch that triggers many searches might take longer to complete. Allow for that if the nightly job has a deadline.